**Tunneling the authorization server: the two failures it fixes**

Sending Claude's calls to the OAuth authorization server through the MCP tunnel is the Claude Enterprise remedy for two failures of default sign-in. In the first, a private authorization server lists internal hostnames in its metadata, which is usual for such servers. In the second, a public authorization server has a source-IP allowlist that blocks Anthropic's outbound IP addresses. No such setup is required when the server is public, publishes public endpoint URLs, and has no allowlist that blocks Anthropic.